**How to request a report with `/performance-report`**

These steps use the performance-report skill in the Marketing plugin from Anthropic's knowledge-work-plugins GitHub repository.

1. Install the plugin.

```bash
claude plugin marketplace add anthropics/knowledge-work-plugins
claude plugin install marketing@knowledge-work-plugins
```

2. Start the skill. Run `/performance-report`, which hints at an argument of `<time period or campaign>`, or ask in plain words for campaign results, a metrics summary, a performance analysis or a marketing report.

3. State the report type and the time period, such as last week, last month, last quarter or a custom date range.

4. Supply the data. When a marketing analytics tool is connected, the skill tells Claude to find out which accounts and platforms are available and then pull performance data automatically. With a product analytics tool connected, it tells Claude to pull the data automatically. With neither, Claude is told to ask you for it: "Please paste or share your performance data. I can work with spreadsheets, CSV data, dashboard screenshots described in text, or just the key numbers."

5. Add either of the two optional inputs if you want them. A comparison period, prior period or year-over-year, gives trend context. A stakeholder audience says who will read the report, so that it can follow an executive summary style or a detailed analyst view.

6. Read the top of the report. The executive summary holds a 2-3 sentence overview, a headline metric marked up, down or flat against the prior period, one key win and one area of concern. The Key Metrics Dashboard follows as a table with the columns Metric, This Period, Prior Period, Change, Target and Status. Status is On track (meeting or exceeding target), At risk (below target but within acceptable range) or Off track (significantly below target).